Lucia is building a hiking-planner agent in Python with two custom functions. One takes a single coordinate. The other takes a difficulty chosen from a fixed list, a distance within limits, and a note that may be omitted. She wants to know how much input description each needs.

The Claude Agent SDK's `@tool` decorator takes an explicit `input_schema` argument, and in Python that argument has two forms. The short form is a dict mapping parameter names to types:

```python
{"latitude": float}
```

The Agent SDK converts this to JSON Schema for her, which suits the coordinate function. The long form is a full JSON Schema dict, for cases that need enums, ranges, optional fields, or nested objects. Her second function calls for it: the difficulty is an enum, the distance is a range, and the note is an optional field.